`roles/claude.viewer`, `roles/claude.user` and `roles/claude.admin` are the predefined IAM roles of Claude Models on Google Cloud (Anthropic managed), each granted on the project. Claude Viewer, the first, is read-only and has every `get` and `list` permission on workspace resources. Claude User, the second, keeps those and can also create and change workspace resources. Claude Admin, the third, includes everything Claude User allows along with the permissions checked on the Anthropic organization.